A developer maintains a coding agent that can hand pieces of work to helper agents. Asked to audit forty configuration files, the agent, now on Claude Opus 4.8, reads them by itself one after another and leaves the helpers idle.

These helpers are called subagents, and Claude Opus 4.8 tends to spawn fewer of them by default. Prompting can steer the behavior: the model needs explicit guidance about when a subagent is desirable. A toy example for coding looks like this:

```text
Do not spawn a subagent for work you can complete directly in a single response (e.g. refactoring a function you can already see).

Spawn multiple subagents in the same turn when fanning out across items or reading multiple files.
```

The first rule keeps small jobs with the main agent. The second covers the forty-file audit, where several subagents should start in one turn.